Two lawyers compare notes. One works in-house and is never asked which file her board consent belongs to, while the other gets that question whenever he starts without having picked one.

The difference comes from a setting that the written-consent skill of the corporate-legal plugin (anthropics/claude-for-legal) tells Claude to check: `## Matter workspaces` in the practice-level CLAUDE.md. If `Enabled` is `✗`, the default for in-house users, Claude uses practice-level context only and the matter machinery stays invisible. If workspaces are enabled and no matter is active, Claude asks which matter the work is for. The second lawyer can answer in either of two ways. He can run this command:

```
/corporate-legal:matter-workspace switch <slug>
```

Alternatively, he can reply `practice-level`.